**Troubleshooting: the sandboxed agent isn't using the customer's current token**

This entry covers agents that call Claude from a sandbox with a Linked billing customer's OAuth access token, read from a configuration profile named `customer`. Linked billing belongs to Claude Platform OAuth, which is in beta.

**The client seems to ignore the profile.** Check first that it points there: `ANTHROPIC_CONFIG_DIR` must hold the configuration directory, and `ANTHROPIC_PROFILE` must be `customer`. Then look for competing credentials, because each one can take precedence over the profile. Unset `ANTHROPIC_API_KEY` and `ANTHROPIC_AUTH_TOKEN`. In Claude Code, also remove `CLAUDE_CODE_OAUTH_TOKEN` and the `apiKeyHelper` setting.

**The profile is selected but no token is found.** The `credentials` folder belongs next to `configs`, in the same configuration directory. `credentials/customer.json` has to be written before the agent starts, in this shape, with `expires_at` given in Unix seconds:

```json
{
  "type": "oauth_token",
  "access_token": "sk-ant-oat01-...",
  "expires_at": 1793635200
}
```

**Requests get `401 authentication_error` a few minutes after a refresh.** That is the response an earlier access token receives once it has been replaced, so check whether the file still holds the old value. Your back end should write the file again right after each refresh. Restarting the agent is unnecessary, since the SDK picks up each new token.

**A request gets `400 invalid_request_error` when it names a different user profile.** A user profile is the record of yours that a customer's connection is tied to. This error is expected: a customer's token is limited to that customer and can't name another of your user profiles.